**Did the new helper actually run?**

Mei-Lin, a freelance web developer, has just saved her first reusable code-review helper for Claude Code. She isn't sure how to start it, or how she would know that it did the work instead of the main conversation.

Her helper is a custom subagent named `code-improver`, and she uses it by asking Claude to delegate to it by name:

```text
Use the code-improver agent to suggest improvements in this project
```

Claude hands the job over, and the subagent scans the codebase and returns its suggestions. The evidence is in the transcript, where the delegation shows up as a tool call row with the subagent's name and then a short task description, for example `code-improver(Suggest code improvements)`.

Should Claude be unable to find the freshly created subagent, Mei-Lin restarts Claude Code and asks again.